Paying with Shop Pay, Shopify's wallet, in Claude Duet takes four steps:

1. Ask Claude Duet for what you need, like "Order more shipping labels, same as last time."
2. Claude Duet finds the item and asks you to approve the purchase.
3. Click "Review in Shop Pay," then approve the purchase.
4. Claude Duet pays using a one-time card that is scoped to the approved amount.

Claude Duet is a research preview for Pro and Max plans in the US.